**Q: Go SDK, org activity summaries by day. Which method?**

Call `client.Organization.Analytics.Summaries.List` in the Anthropic Go SDK (anthropic-sdk-go). Its arguments are a `context.Context` and a query value of type `anthropic.OrganizationAnalyticsSummaryListParams`. On the wire it is GET /v1/organizations/analytics/summaries. The result is a page, `*pagination.PageCursor[anthropic.AnalyticsSingleDayActivitySummary]`, returned together with an `error`. Watch the naming when you type it: the resource is plural (`Summaries`), the params type uses the singular `Summary`, and the item type is `AnalyticsSingleDayActivitySummary`.

```go
// query is an anthropic.OrganizationAnalyticsSummaryListParams
page, err := client.Organization.Analytics.Summaries.List(ctx, query)
if err != nil {
	return err
}
```